**Briefing: data subject requests, holds and subpoenas in Anthropic's legal-response skill**

The legal-response skill in Anthropic's Legal Productivity Plugin drafts templated replies to legal inquiries, and it lists escalation triggers, the conditions under which Claude is told not to use a template. This briefing covers three categories.

**Data subject requests** (requests to access, delete or correct data). The skill escalates when a minor's data is involved or the request comes from or on behalf of a minor; when a regulatory authority rather than an individual is asking; when the data is subject to a litigation hold; and when the requester is a current or former employee with an active dispute or HR matter. It also escalates for a scope that is unusually broad or appears to be a fishing expedition, for data processed in a jurisdiction with unique requirements, and for special category data (health, biometric, genetic).

**Discovery holds** (litigation hold notices directing custodians to preserve data). Seven triggers apply: potential criminal liability; a preservation scope that is unclear, disputed or potentially overbroad; questions about whether certain data falls in scope; prior holds for the same or a related matter; a hold that may significantly affect ongoing business operations; a conflict with regulatory deletion requirements; and a custodian's objection to the scope.

These two lists meet where preservation and deletion collide. A data subject request escalates if the data is under a hold, and a hold escalates if it conflicts with regulatory deletion requirements.

**Subpoenas and legal process.** Counsel review is always required here, and templates are starting points only. Privilege issues, third-party data, cross-border production issues and an unreasonable timeline are listed as additional triggers.